**Q: My team keeps talking about MCP, and I'm about to start the Claude course for Vertex AI on Claude Academy. Will it teach me the server side, the client side, or both?**

MCP stands for Model Context Protocol, and the course "Claude with Google Cloud's Vertex AI" has a module with that name whose lessons touch both sides. It covers MCP clients, defining tools with MCP, the server inspector and implementing a client.

Resources and prompts each get a pair of lessons. For resources, these are Defining resources and Accessing resources. For prompts, they are Defining prompts and Prompts in the client. An MCP review lesson and a quiz close the module.